A `401 authentication_error` from the Workload Identity Federation token exchange (`POST /v1/oauth/token` on Claude Platform) has six listed causes:

1. The JWT `iss` claim differs from the registered `issuer_url`.
2. The JSON Web Key Set (JWKS) could not be fetched, is stale, or lacks the signing key.
3. The `exp` claim has passed.
4. The claims fail the federation rule's `match` block.
5. The rule does not exist, is archived, or is not authorized for the JWT.
6. `workspace_id` is omitted on a rule enabled for all workspaces or for more than one.